Responding to a leak comes ahead of all other upkeep on a Claude Enterprise MCP tunnel. If a tunnel credential has leaked, put aside expiry tracking and renewal checks until the leak has been handled. The tunnel credentials are the connect token, the server certificate and the certificate authority (CA). Research preview tunnels get no exemption: the leak is dealt with first there too, even before you read the guidance on upgrading.